**Q: Three fallback models configured, one answer back. How do I tell which ones ran and why the earlier ones said no?**

Two parts of the response cover it. With server-side fallback, the Claude API beta (`server-side-fallback-2026-07-01`) that retries a refused request on another model, `usage.iterations` lists every model that ran, in the order it ran. The response's `fallback` blocks supply the other half: the category of each refusal.

One case looks odd at first. If a fallback model answered and the response has no `fallback` block, sticky routing sent the turn straight to that model and no model declined; identify such a turn by its `fallback_message` entry. And when the final response is still a refusal, read `stop_details` along with `usage.iterations`.